Rillet, an agentic ERP on Claude Marketplace, has a direct connection with Claude. Through that connection, AI agents receive the context and tools to reason, execute multi-step accounting workflows and take action. Rillet's listing states that every answer and action is grounded in four things belonging to the company: its live ledger, transactions, contracts and accounting policies. It also says that humans retain control.